Extra Compose files and a custom project name each require one variable in the terminal where you upgrade self-hosted Claude Managed Agents on Docker Compose. For extra files, name them all, counting `docker-compose.yml` and `docker-compose.override.yml` if you have one, as in `export COMPOSE_FILE=docker-compose.yml:docker-compose.egress.yml`. For a project name of your own, export it under the variable `COMPOSE_PROJECT_NAME`.